**Why a plugin or bundled `verify` skill doesn't trigger pre-commit runs in Claude Code**

If Claude is not told to run your check before committing even though a `verify` or `simplify` skill exists, look at where it comes from. One shipped in a plugin, enabled on your claude.ai account, or bundled with Claude Code is ignored for this purpose. Save it instead as a personal skill (`~/.claude/skills/verify/SKILL.md`), a project skill (`.claude/skills/verify/SKILL.md`) or an enterprise skill; a same-named `.claude/commands/` file in those locations also works. This is the location requirement of the run-before-each-commit instruction, which needs Claude Code v2.1.286 or later.